A frontend engineer named Tomás has hard-coded a list of the operations his inbox assistant can perform. Each time a teammate adds one on the server, his copy falls out of date.

In the Actions Specification (v2) of the Claude Agent SDK email-agent demo, the server supplies this list. The operations are defined by action templates: TypeScript files that export a `config` (metadata and a parameter schema) and a `handler` function. When a client connects over WebSocket, the server sends the available templates in one message:

```typescript
{
  type: "action_templates",
  templates: ActionTemplate[]
}
```

Tomás can drop his static list and read the `templates` array when a message of type `action_templates` arrives. The message goes from server to client on connection, and its shape has no `sessionId` field.